**My Claude Desktop SSH link works on my laptop but not for my colleagues. I used the short nickname I always type for that server. Shouldn't the link carry that over?**

It doesn't. If the nickname is an alias from your `~/.ssh/config` file, it works as the `ssh_host` value only for users who have that same entry in their own SSH config. A colleague without the entry can't use the link that way.

For a link you share, write the actual host in `ssh_host`, as in `claude://code/new?ssh_host=build.example.com`, and leave out the username so each person logs in under their own account. Also check your colleagues' app version, since `claude://code/new` SSH links require Claude Desktop v2.110.0 or later.